Tomasz, an administrator at a design agency, ran his Rust onboarding script with a mistake in it and asked a contractor to join the organization with the wrong details. He searches the client for a way to edit what he sent and finds nothing.

No such method exists. In the Anthropic Rust SDK, the beta invites resource `client.beta().organization().invites()` offers exactly four methods: `create`, `retrieve`, `list` and `delete`. It has no `update`. What Tomasz can do is delete the faulty invite with `delete(InviteDeleteParams)`, which calls `DELETE /v1/organizations/invites/{invite_id}`. Awaiting it returns `InviteDeleteResponse`, a different type from the `BetaOrganizationInvite` that `create` and `retrieve` return.

```rust
// params: InviteDeleteParams
client.beta().organization().invites().delete(params).await
```

For a corrected invite, he calls `create(InviteCreateParams)`, which sends `POST /v1/organizations/invites`.